Searching a codebase for "vertex" helps locate the client code to replace when you leave Claude Models on Google Cloud (Google managed). In Go, `vertex.WithGoogleAuth()` becomes `googlecloud.NewClient()`, and in Rust, `vertex::ClientBuilder` becomes `google_cloud::Client`. Java moves from `VertexBackend` to `GoogleCloudBackend`, and C# moves from `AnthropicVertexClient` to `AnthropicGoogleCloudClient`. Ruby code swaps `Anthropic::VertexClient` for `Anthropic::GoogleCloudClient`, while PHP code swaps `Anthropic\Vertex\Client` for `Anthropic\GoogleCloud\Client`. For cURL, edit the body, headers, and URL. The replacements are the clients for Claude Models on Google Cloud (Anthropic managed).